"Build faster with Claude on Google Cloud" is a technical webinar series produced by Anthropic and Google Cloud. Its intended audience is developers, specifically those who want to move from prototype to production. The series is technical in nature, and each of its sessions takes up one specific implementation topic, with live demos and answers to the questions developers most commonly ask.